The `root-cause-capa` skill in Anthropic's Claude for Manufacturing plugin reads plant evidence onto one timeline, ranks candidate root causes for a defect and drafts the 8D report. Two metrics are named for it. The first is CAPA closure time, where CAPA stands for corrective and preventive action. The second is first-pass yield.